An empty `audience` array in a Claude project sharing record means that nobody but the project's creator can see the project. A non-empty array lists entries typed `"organization"`, for visibility to members of the owning organization, or `"public"`. The Claude Compliance API returns such a record from `GET /v1/compliance/activities` for an update to a project's sharing settings, under the type `claude_project_sharing_updated`. This excerpt shows a project shared with its organization:

```json
{
  "type": "claude_project_sharing_updated",
  "claude_project_id": "claude_proj_01Ab...",
  "audience": [{"type": "organization"}]
}
```